**New to Claude Code. If auto mode loses its server checks, will I have to approve every file read and edit?**

You won't. In a session without the server's checks, which from February 16, 2027 means you approve checked actions or Claude Code denies them, the prompts cover only actions that auto mode would check. Those include shell commands that change something. Read-only actions still run without asking, and so do most file edits inside your working directory. The exception is protected paths, which aren't covered by that allowance. In practice, Claude Code can read your project and make most edits to it as usual, while a shell command that modifies something stops for approval or gets denied.